With the analysis for a proposed data-migration consultant finished, a procurement specialist at a hospital supplier expects the paperwork to come next from the same command. It will not. The `worker-classification` skill in Anthropic's claude-for-legal employment-legal plugin lists drafting the contractor agreement or the SOW (statement of work, used in company-to-company vendor engagements) among the things it does not do.

Its job is to run the applicable jurisdiction tests on a proposed arrangement and flag where the facts conflict with the intended structure. The output can point toward the contract without writing it. When independent-contractor status is viable, for example, the next-steps text says: "Proceed — ensure the written agreement reflects the terms that support IC status under the researched test." The specialist has to get the agreement itself drafted some other way.